Setting up tool search on Claude Platform takes two steps. First, mark the tool definitions that should be held back with this setting:

```
defer_loading: true
```

Second, add a tool search tool. From then on, the deferred definitions remain outside the context window until Claude asks for them. Claude discovers those tools on demand, so their schemas aren't loaded into context upfront.